Passing an `ant` CLI access token to the Claude API means presenting it as a bearer token: the word `Bearer`, a space, then the token. From a shell, the token can be fetched while the request is being built, with no copying by hand. The header that holds this value is `Authorization`, written for `curl` like this:

```bash
-H "Authorization: Bearer $(ant auth print-credentials --access-token)"
```